**Account switching and SSH host limits in Claude Desktop**

Suppose an employee opens Claude Desktop on a company laptop and signs in with a personal Claude account, or with a different organization. The company's server-managed settings don't deliver their SSH host list in that case, so it can't restrict where the employee's SSH sessions connect. A list deployed to the laptop itself covers this situation. For that reason, keep `sshHostAllowlist` in the managed settings on each computer as well as in server-managed settings.